**Bootstrap server delivery model**

A bootstrap server is an HTTPS endpoint, operated by the organization, that holds the settings for Claude Desktop on third-party (3P), the Claude Desktop app configured for third-party inference. At sign-in it returns the user's configuration, and it keys its response to the signed-in user. Devices get only a minimal profile containing the bootstrap keys: `bootstrapUrl`, and optionally `bootstrapOidc` or request headers.